**Two checks, in order, on each Claude response of a resumable turn**

The absence of a resumption token doesn't say why a response stopped: the turn may have ended, the model may have called a tool or refused, or a limit may have been reached. The Resumable Messages beta therefore calls for two checks. First, look for an `available` token in `stop_details`, which every response carries once the feature is on. Second, when there is none, distinguish `end_turn` (turn over) from `tool_use`, `refusal`, `schema_enforcement_failed`, `model_context_window_exceeded`, `max_tokens`, `server_timeout` and `pause_turn`. The field for that second check is `stop_reason`.